A senior dealmaker is sceptical of AI because his results come from reading people and making hard calls. He asks which part of his week a tool could usefully take over. Jackie Vullinghs, Partner at the venture firm Airtree, addressed this in a Q&A with Anthropic. Claude Cowork had the most impact there on tasks with a narrow, explicit scope that the team does routinely, such as meeting preparation. In Vullinghs's view, the judgment, conviction and founder relationships that define great venture investing will always be human. That is the reason to automate the knowledge work that consumes most of an investor's week, since every hour of research and preparation is an hour not spent with a founder. The value of AI in such a workflow, Vullinghs said, "isn't replacing judgment; it's in protecting the time and space for it."